**The connect token and the log line that confirms it**

The connect token is one of the tokens of a Claude Enterprise MCP tunnel, distinct from the setup token, whose holder can add or revoke a certificate authority on the tunnel. Its acceptance by Anthropic is recorded in the tunnel client's log as `relay authenticated`. Searching for that text is how you verify the tunnel after routing the stack's outbound connections through an HTTP forward proxy, on Helm and on Docker Compose alike.